**When Claude Code actually removes orphaned plugin dependencies**

Nothing is deleted by a plugin prune until you give consent, and there are two ways to give it. One is to answer the `Remove? [y/N]` question that follows the list of unneeded auto-installed dependencies in an interactive terminal. Declining isn't treated as a failure: the exit code is `0` for yes and for no. The other is to approve in advance, which removes them with no question and reports `Removed N auto-installed plugins: <names>`. That advance approval is the `-y`/`--yes` flag on a `claude plugin prune` run without `--dry-run`.